Nadia administers developer machines. Her Claude Code settings turn the sandbox on and exclude a few commands from it. On one machine the sandbox fails to run, and a developer reports that an excluded command now asks for permission before writing a file.

The explanation is a change in Claude Code 2.1.309. It applies while the sandbox is enabled but cannot run. In that state, commands the settings exclude from the sandbox ask before writing to the sandbox's write-list paths. The unsandboxed fallback is also refused there.

Nadia can tell the developer that the prompt is expected on 2.1.309 when those conditions meet: the sandbox is enabled, it cannot run, and an excluded command is writing to a write-list path. The unsandboxed fallback is not available as a way around it.